**How to Add the Prior Auth Review Sample Skill for a Team or Enterprise Organization in Claude.ai**

These steps are for Organization Owners on a Claude Team or Enterprise plan. The Prior Auth Review skill processes prior authorization request packets and performs initial checks for a human reviewer to verify. It is a sample, offered as a starting point that you customize for your own use cases, so the procedure includes an editing step before the upload.

1. **Get the package.** Download the ZIP file for prior-auth-review-skill.
2. **Review and adapt it.** Go through the sample skill thoroughly, then make the edits and adjustments that fit your organization's workflows. The skill has a README.md file, which should be reviewed before the skill is used.
3. **Check two switches.** Open Organization settings and search for "Skills". Click the first result. Make sure that the switch for skills and the switch for code execution are both turned on.
4. **Upload.** Open your organization's skills and plugins, select the add button at the top, and upload the skill zip file.

Steps 3 and 4 happen in different places. The switches are found through the search in Organization settings, while the add button sits at the top of the organization's skills and plugins. Step 3 is finished only when both switches are on, so an owner who finds skills enabled should still look at code execution before moving to the upload.